"One owner" is a habit for keeping a shared Claude Cowork plugin from quietly going stale. Every plugin (a bundle of skills) that is shared across a team should have a named person responsible for it. That person has three jobs: reviewing changes, running the evals after edits, and deciding when the plugin should be updated or retired.